Block trading means trading the same security across many households at once. The portfolio-rebalance-review skill in Anthropic's Claude for Financial Advisors plugin treats it as out of scope, since the skill has a single-household design. As part of the execution feasibility check on a draft rebalance plan, the skill tells Claude to note block trading as a known limitation and not to attempt aggregating trades across households.